**A 403 when disabling a Claude API key**

When a request to turn off an API key comes back with HTTP status 403, the response body's `error.details.error_code` value can distinguish two specific cases that share that status. One is `sandbox_egress_restricted`, and the other is `api_key_requester_unconfirmed`. These are the endpoint-specific codes of the Claude API's Disable API Key endpoint, which may return the general HTTP errors too.